`X-RateLimit-Remaining` headers are what the `build-zoom-rest-api-app` skill, in the partner-built Zoom plugin (anthropics/knowledge-work-plugins), advises monitoring proactively when calling the Zoom REST API. The advice follows from how Zoom counts usage: rate limits are per account, not per app. All apps on the same Zoom account share those limits, so one heavy app can impact the others.